The cold-start-interview skill in Anthropic's commercial-legal plugin gives Claude two directions for writing the practice profile, the file that records how a contracts team works. The first is to use the team's own words where possible, because the profile is a document about their team that they will read and edit, and is not a config file. The second is to re-read, before writing, the playbook, escalation matrix, templates and signed agreements shared in Parts 2, 3 and 4, without relying on memory from earlier in the conversation.